**Turning a report into slides without leaving Office**

Before each board meeting, Graham, a finance analyst, converts a long Word report into a PowerPoint deck. He copies sections into a browser chat with Claude, then copies the suggestions back onto slides, switching windows dozens of times.

Claude for M365 fits this job. It puts Claude inside Word, Excel, PowerPoint, and Outlook, and its answers are based on the organization's documents. It is the product for drafting decks, docs, and email inside the Office apps, and turning a document into a slide deck is exactly that kind of task. After Claude for M365 is set up, Graham works with Claude in the Office apps themselves. It should not be confused with the Microsoft 365 connector, which brings Microsoft 365 data into a Claude chat and not into the Office apps.